A procurement analyst saved some cost figures from an Anthropic post in early September 2026. Weeks later he reopens the post and finds a newer model in several of the comparisons, and he wonders whether he copied from the wrong page. He did not. "Reducing cost and improving performance with Claude Platform" was originally published on September 8, 2026, with benchmarks reflecting the cost and performance of Opus 5 and Sonnet 5. Opus 5.5 launched on September 22, 2026, and Anthropic then re-ran several of the benchmarks to incorporate or highlight it. An update note at the top of the article explains the change. Because the note says several benchmarks were re-run, not all of them, he should check which model each figure names before quoting it in his report.